**My generation job on Claude Opus 4.7 needs responses longer than 128K tokens. Is that a hard wall, or is there some way past it?**

There is a way, provided the job can run as a batch. The 128K figure is the limit on the synchronous Messages API. On the Message Batches API, a beta raises the ceiling to 300k output tokens when you send this beta header:

```
output-300k-2026-03-24
```

Claude Opus 4.7 supports it. The other supported models are Claude Opus 5.5, Claude Opus 5, Claude Sonnet 5.5, Claude Sonnet 5, Claude Haiku 5.5, Claude Opus 4.8, Claude Opus 4.6, and Claude Sonnet 4.6. Check that list before switching models if your job depends on the longer output.